After a first post on what it had learned from building teams with multiplayer AI, Anthropic continued its series on human-agent teams by turning to another company. For the second post it talked with Slack's Chief Product Officer, Jaime DeLanghe, about her best practices. That conversation was published under the title "Turning conversation into knowledge: how Slack builds human-agent teams."